# Sorting exercise: your job or Anthropic's?

A self-hosted environment in Claude Managed Agents splits responsibilities between two parties. Assume the environment was made with the Python SDK's beta environments API:

```python
client = anthropic.Anthropic()

environment = client.beta.environments.create(
    name="self-hosted", config={"type": "self_hosted"}
)
```

Decide who handles each item below, then check the answers.

1. Running the agent loop
2. Executing a bash command that the agent requested
3. Deciding how much capacity the sandboxes get
4. Opening the network connection between the two sides
5. Carrying a tool's output to the model
6. Shaping the sandbox's networking

## Answers

1. **Anthropic.** Self-hosting leaves the loop on Anthropic's orchestration layer.
2. **You.** Tool execution is the part that moves, so bash, file operations and code run in your container. The tools `web_search` and `web_fetch` are excluded from that move and stay on Anthropic's servers.
3. **You.** The call above returns an environment with an `env_...` ID, and its config is complete as written. No pool or capacity sub-field exists to fill in.
4. **You.** Your worker, the process that picks up work and runs the tools, long-polls a work queue that Anthropic hosts. The connection always starts inside your network and goes out. Anthropic never dials in.
5. **Anthropic.** Inputs and outputs of tool calls flow to its control plane, which is how the model gets to see results.
6. **You.** The `{"type": "self_hosted"}` config has no networking sub-field either, so those settings live in your own infrastructure.